**When a browser toolset failure lands in your code instead of Claude's context**

Normally a `ToolError` becomes an error result and the run continues. Raised inside `_browser_state` (TypeScript: `browserState`), the driver method that reports state, it ends the run instead, as does any other exception there. A configuration error, SDK misuse during a call, or a call after `close` has the same outcome in the browser toolset (beta, Anthropic Python and TypeScript SDKs). Claude sees nothing, and the exception passes uncaught through the tool runner or `tool_result` (`toolResult`) to the caller. The exception type is `ToolsetUsageError`.